**Can I move a local session into a Claude Code project from the desktop app, and what happens to the original?**

Yes, if the option appears. Open the session's menu in the desktop app and choose **Move to project**, either there or in the **Move** submenu. The session becomes a thread, one of the worker sessions in the project (Projects are in public beta). **Move to project** isn't available on Enterprise plans.

The app copies part of the session and archives the original, so if the session has a worktree, deal with keeping its uncommitted changes before you move it. The app can leave the original open if part of it couldn't be moved. Deleting the thread or the project later doesn't delete the original local session.